Kofi runs a hobby game server on a virtual private server (VPS) rented from Hostinger. Players complained about lag overnight, so he wants to see how the machine behaved, and he also plans to take a snapshot before adjusting the firewall. He would like to do it all from Claude Code.

The Hostinger Connector plugin, available in the Claude marketplace, lets Claude control Hostinger VPS firewalls, snapshots and monitoring. Those three areas match his three jobs. The plugin connects Claude to Hostinger's remote MCP server, and Kofi describes what he wants without memorizing commands. To check on the previous night, he can use an example prompt from the plugin's listing: "show VPS metrics for the last 24 hours". The snapshot and the firewall change are requested in the same plain-language way.